**The Add key dialog for Azure Key Vault CMEK**

**Add key** starts the registration of a customer-managed encryption key (CMEK) on both Claude Platform and Claude Enterprise. It asks for a **Display name** and a provider, where you select **Azure Key Vault**. The details step shows an **Organization tag**, and you should check that your key carries it. Fill in **Vault URI**, **Key name** and **Tenant ID**, put nothing in **Client ID**, and click **Add**.